The CallMeMCP Phone plugin in the Claude marketplace ships without any code of its own. It relies instead on a hosted MCP at callmemcp.com. To work, it also needs the /call-me app, which comes from callmemcp.com as well. Its listing states this directly: "Hosted MCP at callmemcp.com, no code in this plugin."